A senior developer with years of experience hears about tools that build web apps from typed requests and assumes they are for beginners only. She asks a colleague whether such a product has anything to offer someone who already knows how to code.

Lazy AI, which uses Claude to automate tasks such as cloud deployment and code generation, had two aims, according to Anthropic's case study of the company. The first was to open web development to new audiences. Professional web development traditionally often required formal training and coding experience, and Lazy AI saw an opportunity to reach people with limited technical skills. The second aim concerned people like the senior developer: a platform that automates complex tasks would allow experienced developers to focus on more complex, high-value tasks. Both aims rest on one mechanism, building functional web applications through simple conversational prompts.